Fourteen files in a farm-equipment rental codebase each create their own Claude client. The team lead wants timing records for all of those calls and dreads editing every constructor.

No constructor edits are needed. The Anthropic TypeScript SDK works with globally registered OpenTelemetry components. Three are registered at startup: a tracer provider (which creates spans, the timed records of operations), a context manager (which lets SDK spans nest under the app's spans) and a propagator (which the SDK uses to send the `traceparent` and `baggage` headers). After that, a plain `new Anthropic()` with no tracing options produces spans for calls such as `client.messages.create(...)`.

```typescript
trace.setGlobalTracerProvider(provider);
context.setGlobalContextManager(new AsyncLocalStorageContextManager());
propagation.setGlobalPropagator(
  new CompositePropagator({
    propagators: [new W3CTraceContextPropagator(), new W3CBaggagePropagator()],
  }),
);

const client = new Anthropic();
await client.messages.create({
  model: "claude-opus-5-6",
  max_tokens: 1024,
  messages: [{ role: "user", content: "Hello, Claude" }],
});
```

The provider must be registered before the first call that should be traced.